A setup script that exited with an error used to keep a Claude Code session in the cloud from starting at all. On October 30, 2026, version 2.1.314 changed the outcome so that the session came up despite the script's error. The sessions covered by this change were cloud sessions started from the web, desktop and mobile apps.